On its public-disclosure screen, the invention-intake skill of Anthropic's ip-legal plugin (claude-for-legal repository) names events that are usually not "public" for § 102 purposes. They are confidential customer demonstrations under a non-disclosure agreement (NDA), internal use, beta releases to named parties under NDA, and draft papers not yet submitted. The skill cautions that this depends on the facts. When the disclosure went to a customer or external party, even under NDA, the specifics are flagged for the prosecution team to assess.